Efficiency is the stated reason that Anthropic's prior-auth skill (anthropics/healthcare) has Claude run provider verification, diagnosis code validation and coverage policy search at the same time. The three tasks go through the NPI, ICD-10 and CMS Coverage MCP connectors respectively. Each call is announced to the user beforehand, as in "Searching coverage policies via CMS Coverage MCP Connector...", and reported afterwards when it succeeds. This stage is Step 2, "Parallel MCP Validation", of the Intake & Assessment subskill.